**Q: 5-minute vs. 1-hour prompt cache on the Claude API: same write price?**

No. A cache write, meaning tokens stored into the prompt cache, is billed above regular input, and the premium depends on the duration. The 5-minute duration costs 1.25x the input rate, and the 1-hour duration costs 2x the input rate.

When you total a task's cost, give cache writes their own line and apply the multiplier that matches the duration used. The pricing page publishes this multiplier structure, so read the values from it at the same time you fetch per-model rates. Don't fill them in from memory.